List Project Tag Values is an endpoint in the beta organization reference of the Claude API. It is called with the GET method on this path:

`GET /v1/organizations/apps/project_tag_keys/{project_tag_key_id}/values`

The `{project_tag_key_id}` segment of the path identifies a project tag key, and each tag key has a list of values. The endpoint returns the values on that key's list, ordered by their lower-case form.